**Q: Two nearly identical Go calls, both creating an `mcp_oauth` vault credential from a `limited` sandbox. One gets 403, the other succeeds. What differs?**

Check whether the failing one sets `Refresh` (`refresh` in languages other than C# and Go). In Claude Managed Agents (beta), a create or update of an `mcp_oauth` credential that carries this block already returns 403 from a `limited` cloud sandbox, whichever organization owns the key.

The call that works is on borrowed time. With no refresh block, creating the credential or updating its `Auth` also ends in 403: in stages from December 14, 2026 for a key from another organization, and from a later date for a key from the session's organization. Move both calls out of the sandbox.